At a biotech startup, a project lead has a question that touches genetics, gene expression, and cancer data at once. He wants to know how much setup an AI research tool needs for work that crosses fields, and what he takes on by using outside databases through it.

Anthropic's Claude Science ships with configurable capabilities for common scientific workflows, backed by optional connections to more than sixty scientific databases and roughly 150 curated skills. When a project spans domains, it plans and routes across them automatically.

There is a condition attached. Public databases and other third-party resources are governed by their own licenses and use terms. Organizations are responsible for ensuring that their use, including commercial use, complies with those terms and with their own entitlements. That responsibility therefore rests with the startup for each resource it connects.